**8.5pt text and 6pt header spacing**

Half a point smaller than the global 9pt default, body text of 8.5pt (written as size: 17) is one way a one-page tear sheet fits more information. Headers get 6pt of space above them where the global style uses 12pt, and rules are followed by 2pt. Information wins over whitespace throughout. These settings belong to the equity research template, which the S&P Global plugin's tear-sheet skill calls the densest of its tear sheet types.